Blank chat bubbles keep appearing in a media company's internal browser for Claude conversations, and testers file each one as a rendering bug.

The browser draws on the Compliance API's local session messages endpoint, which returns Claude Enterprise transcripts of sessions on users' machines. A message whose `provenance.type` is `content_unavailable` has content that cannot be returned, so its `content` array is empty. The bubble can display a caption chosen from `provenance.reason`:

- `not_captured`: no content is available for the turn.
- `client_aborted`: the client disconnected or canceled before the response completed.
- `cmek_key_revoked`: reserved for an unavailable customer-managed key and not currently returned.
- `retention_elapsed`: the content aged past retention.
- `oversize`: one message exceeded the per-message size bound and is still returned, with empty `content`.

A generic caption should cover reasons the browser does not recognize.